**Check the send date when a 503 won't go away (AWS)**

On Claude Platform on AWS, the date a flagged message was sent can explain why reading it through the Safety Cases API fails with 503 every time. Compare that date with the moment the workspace began using its safety data bucket, because earlier messages can keep giving this error. For a message that the API still won't return, your own logs or its Transcript offer other ways to investigate.